**Am I right that SMS doesn't have to be turned on before I start a Zoom Phone integration, as long as the account has Zoom Phone itself?**

That matches the lifecycle in the phone skill of the partner-built Zoom plugin in Anthropic's knowledge-work-plugins repository. Its first stage, Provision, calls for an account that has Zoom Phone, and it lists SMS enablement as optional. The second stage is Authorize, in which an OAuth app is installed and scoped for the Phone operations that the integration requires. Both stages come before Initialize UI, the third stage, where the Smart Embed iframe or script gets loaded.